**I'm new to making videos with QuickDesign through Claude. What should I expect to see before the first clip renders?**

A plan summary, which the QuickDesign skill calls Gate 1. Claude first resolves your inputs (uploads, prompt and model selection). It then lists the type of job, the model, the references, the style, the script length and its segments, voice continuity and an estimated cost in credits. The cost part of the skill's example looks like this:

```
Estimated cost:
  Seg 1 R2V (12s, 1080p):  480 cr
  Seg 2 R2V (12s, 1080p):  480 cr
  Total Seedance:          960 cr

OK to proceed, or want to adjust duration / resolution / audio / aspect?
```

R2V there means Seedance reference-to-video. Claude is told to wait for "yes / proceed / go" or for a tweak from you, and not to infer consent from silence.